A small robotics company runs its builds on a shared server. Its IT lead wants one rule for which files engineers can copy back to their laptops from remote coding sessions, and she doesn't know where such a rule lives.

In Claude Desktop 5.1231.0 or later, the `remoteFileDownloads` key (`limited`, `all`, or `none`) chooses what users can download from an SSH host or a Code session in WSL. She has four places to set it:

- Device management, as a profile or policy. Any such profile also changes how WSL sessions and shell commands in Code sessions work.
- The Enterprise Admin Console.
- A bootstrap server's response, inside the `codeSurface` object.
- The in-app configuration window in 5.11492.0 or later, under **Code surface** while Code is enabled, where the user can change it.